**Stale or inactive hooks after editing Claude Code settings**

Two symptoms can follow a hook edit in Claude Code, and each has its own remedy. When a few seconds have passed since saving and the active-hooks list still displays the previous definition, rerun `/hooks`, which refreshes what is shown. When the hook is listed yet doesn't fire, you need to see hook evaluation as it happens. For that, trigger the relevant tool call in a session launched with `claude --debug`.